Mei is registering her coaching-scheduler app with Zoom for the first time. The form asks what kind of app it is, where Zoom should send users after they approve access, and which permissions to request.

The Zoom plugin for Claude, partner-built and published in Anthropic's knowledge-work-plugins repository, answers these questions in its guide "Building a SaaS App with Zoom OAuth Integration". In Zoom Marketplace, the App Type is OAuth. The redirect URL points to the app's callback route, and the guide's example is `https://yourapp.com/oauth/callback`, where Mei would substitute her own domain. The required scopes, the permissions that users grant, are `meeting:write`, `meeting:read` and `user:read`. The guide's example app creates and lists meetings on each user's behalf, as Mei's will. For more on the flow, the guide points to `oauth/concepts/oauth-flows.md#user-authorization-oauth`.